**I'm new to agents. My team wants ours to close tickets in our issue tracker when a fix lands. On self-hosted Claude Managed Agents, what's the piece that makes that possible?**

That piece is an MCP server. MCP stands for Model Context Protocol, and an MCP server supplies an agent with tools for working in another system. An issue tracker is a typical example.

In self-hosted Claude Managed Agents, two situations call for one. The first is yours: you want agents to read or update data in a service your team uses. The second is having internal tools that can be reached only from your own network. In either case, your self-hosted server connects only to hosts on its allowlist, so allow the MCP server's host before you save the agent.